A colleague left behind working cURL commands and a script in another language for a bus company's lost-property assistant. The PHP developer porting it plans to translate each field name by analogy.

For Claude Managed Agents, that shortcut is unreliable. Classes, methods, namespaces, fields and behaviors of the Anthropic PHP SDK should not be extrapolated from cURL request shapes or from another language's SDK. Known PHP code shows how varied the naming is. A session takes the named argument `environmentID:`, an environment's `config` array uses keys such as `'allow_mcp_servers'`, and the toolset class is `Anthropic\Beta\Agents\BetaManagedAgentsAgentToolset20260401Params`.

When a needed binding has not been seen in PHP form, the developer looks it up in the PHP SDK repository or on the relevant documentation page before writing the call. The older scripts can describe what the assistant should do, while the PHP names come from those two places.